Claude Cowork's remote sessions run the agent loop in an isolated, temporary sandbox on Anthropic-managed infrastructure. Connector authorization tokens never enter that sandbox, because connector calls are made via a reverse proxy that injects the real credentials. The sandbox therefore never holds a credential that can be exfiltrated. Deputy CISO Jason Clinton ties the design to a principle he says Anthropic holds constant: the environment the agent loop runs in should never hold a credential worth stealing.